**Thinking blocks: types, summaries and signatures**

Thinking blocks are the content blocks in a Claude API response that represent Claude's reasoning, and they come in two types, `thinking` and `redacted_thinking`. A `thinking` block has a signature and, depending on the `display` setting, summary text or none; an empty block with a signature is still valid. During streaming the signature comes in a `signature_delta` event, which the SDK's message-building helper keeps. Both types go back in later requests exactly as they were received. A shortened, changed or empty signature produces this 400 error:

```text
messages.{i}.content.{j}: Invalid `signature` in `thinking` block
```